Extra tokens are what change the cost of a Claude API request that involves tools, while the pricing basis stays at total input plus output tokens. A special system prompt adds tokens, and so do tool result content blocks, tool use content blocks and the tools parameter. This is how tool use pricing works according to evaluation answers in the Claude Cookbook guide "Retrieval augmented generation", published on July 2, 2024: the method matches regular requests and the token count is higher.